**Decision guide: how Claude Code reaches the app you want tested**

The route depends on where the app runs and which Claude Code surface you work in.

**An iOS app on a simulated device, from Claude Code Desktop.** Use the iOS Simulator pane, which shows the app running in Apple's iOS Simulator next to the conversation. It is in public beta on macOS for Pro, Max, Ultra, Team, and Enterprise plans. Claude controls the simulator directly here, so computer use isn't needed and you can keep using your screen. Two groups can't use the pane: members of an Enterprise organization that has a HIPAA configuration enabled, and people who use a third-party provider.

**An iOS app on a simulated device, from the Claude Code CLI.** The command-line interface reaches the iOS Simulator through computer use instead of the pane.

**An app with no dedicated pane, from Claude Code Desktop.** Computer use in the desktop app covers this case. It gives Claude screen control for apps that lack a pane of their own.

**An iOS app on a physical iPhone or iPad.** Claude can't control real hardware, because the simulator pane lets it drive simulated devices only. The hands-on part is yours:

1. Run the app on the device from Xcode.
2. Bring the result into the conversation, either by describing what you see or by attaching a screenshot.
3. Ask Claude to work from that description or image.

The word "device" in the context of the pane means a simulated iPhone or iPad, managed in Device Hub on Xcode 27 or under **Window > Devices and Simulators** on Xcode 26 and earlier.